"Is this thing a password, a certificate or something else?" asks a new hire on a used-textbook exchange. The app's listing helper calls Claude, and a teammate has said that it proves who it is with a short string issued by the company's CyberArk tooling.

That string is a JWT-SVID, where SVID stands for SPIFFE Verifiable Identity Document. It is a JSON Web Token (JWT) with a short life, and it carries the workload's SPIFFE ID, a name that begins with `spiffe://`.

CyberArk is now called Idira. Its Secrets Manager product includes Secure Workload Access (SWA), Idira's implementation of SPIFFE, which assigns the SPIFFE ID and issues the JWT-SVID. On Claude Platform, the listing helper presents the JWT-SVID to Workload Identity Federation (WIF) and receives an Anthropic access token for the Claude API in exchange.